A wait of 0.71 seconds instead of 1.03 seconds, a cut of 30.71% in perceived latency, is what the Claude Cookbook's ElevenLabs voice assistant notebook recorded in one sample run with `claude-haiku-5-5` at low effort. The longer figure is the time for a complete reply from `messages.create` in the Anthropic Python SDK. The shorter one is the time to the first token of a streamed reply. Getting text that early is why a voice assistant should call Claude's streaming API, `messages.stream`.